Halfway through a chat with Claude about a museum's new exhibition, a curator named Tomasz wants a mockup of the visitor page and a slide deck for the board. He assumes he has to leave the chat and open a separate tool.

For the mockup he can stay where he is. In a September 2026 update, Anthropic said that Claude Design now works inside any conversation with Claude, including Claude Code and the Artifacts tab. The feature is in beta on paid plans, so Tomasz needs a paid plan, and he then asks for the design in the conversation he already has open.

The board deck has a different entry point. According to the same update from Anthropic, slide decks have their own starting point in Claude Slides.